To give Claude information such as the current branch before it sees the first prompt of a Claude Code session, print that information from a SessionStart hook. Claude Code takes the plain-text stdout of this event's hooks and places it in Claude's context, so a script that does nothing else has no need to build JSON:

```bash
#!/bin/bash
echo 'Current branch: feat/auth-refactor'
```

A hook that returns JSON delivers the same kind of text as a string in the `additionalContext` field of `hookSpecificOutput`, which lands in the context at the start of the conversation.